Form mode and URL mode are the two modes of elicitation, the Model Context Protocol (MCP) feature through which servers request information from users. In the 2026-07-28 specification, form mode (`"form"`) collects structured data in-band, with optional schema validation, and that data is exposed to the client. URL mode (`"url"`) directs the user to an external URL for an out-of-band interaction, and the client is exposed to no data other than the URL itself. URL mode was introduced in the `2025-11-25` specification, and its design may change in future protocol revisions.